**Review comments on a proposal for Claude Platform tooling**

*Proposal item 1: "Create our Claude Platform workspaces and agents with a hand-written script."*

The team wants these resources defined in code and reviewed like other infrastructure. Anthropic's Terraform provider, `anthropics/anthropic`, is made for this: it manages Claude Platform resources such as workspaces and agents declaratively. Please use it here.

*Item 2: "Write a small program for ad hoc Claude API calls from the terminal."*

Anthropic already ships `ant`, a CLI for interactive use and shell scripting. It has typed flags and response transforms. Version `2.24.0` is the latest, released at `github.com/anthropics/anthropic-cli`.

*Item 3: "Treat OpenAI SDK compatibility as our general Claude client."*

That option belongs to the libraries and integrations category, which exposes Claude through another framework's API surface. It suits code that should use Claude through the OpenAI SDK surface, but it is not a general-purpose Messages API client. The same limit applies to the Apple Foundation Models Swift package, which targets Apple's `LanguageModelSession` API. A client SDK is the general-purpose choice.

*Item 4: "Expect the CLI to run our agent loop."*

With `ant`, the client SDKs, and the libraries, we send every request and process every response ourselves. The agent loop, tool execution, and runtime come from Claude Code, the Claude Agent SDK, or Claude Managed Agents.

*Overall.* Please reorganize the proposal around Anthropic's four official tooling kinds for the Claude API: CLI, client SDKs, Terraform provider, and libraries and integrations.